Whenever a spreadsheet-cleaning job runs out of its allowance, the service tells the customer, "Paused, spent so far: …". Its code reacts to the pause on the Claude Managed Agents session stream by firing a second request for the amount, so the message waits on another round trip.

That second request can go. When a session reaches its budget cap, the stream delivers three kinds of event in order:

1. `session.thread_status_idle`, for each thread as it pauses;
2. `session.usage`, a snapshot of cumulative usage and tracked list cost;
3. `session.status_idle` with `stop_reason: budget_reached`.

The `session.usage` event always comes immediately before that session-level idle, and it reports the final cost of the work that hit the cap. The client keeps `list_cost` from the latest `session.usage` and prints it when the idle arrives. Detect the pause from the session-level `stop_reason`, because a thread may report `end_turn`.